Upgrading looks like a one-line change for a railway simulation company. Its agent runs Claude Mythos 5.1 on Amazon Bedrock, where it converses with planners during traffic simulations that last minutes, and the team wants Claude Mythos 5.2.

The conversing depends on async tools on the Messages API, where the wait tool is declared in `tools` and a slow call first gets a `tool_result` block with `status: "running"`. Amazon Bedrock lists Claude Mythos 5.1 for that feature but not Claude Mythos 5.2. Claude Platform on AWS and Microsoft Foundry (hosted on Azure) don't list Claude Mythos 5.2 either.

To stay on AWS, the team would use Amazon Bedrock (bedrock-runtime), through InvokeModel only (not Converse) and outside AWS GovCloud. The other supported platforms are the Claude API, Claude Models on Google Cloud (Anthropic managed and Google managed), and Microsoft Foundry (hosted on Anthropic).